**Size of the Zoom Phone API**

The Zoom Phone API, as counted in the coverage table of the Zoom plugin's Phone reference (`phone.md` in anthropics/knowledge-work-plugins), has 354 endpoint operations, 213 path templates and 47 tags. Operations outnumber path templates because one path can carry several HTTP methods; `/phone/audios/{audioId}`, for example, accepts GET, PATCH and DELETE. Tags are the named groups, such as Alerts or Call Logs, under which operations are listed.